A veterinary clinic's intake assistant keeps many chats in one shared store, keyed by the front desk's login. Two pets' conversations end up under the same key, and reasoning produced in one is replayed into the other.

Preserved thinking on the Claude API ties each `thinking` block to the conversation that preceded it, so a block from another conversation fails the check. On a long conversation, the diagnosis is pattern `foreign_prefix` with kind `unrelated`. A short conversation reports an ordinary kind `multiple` with pattern `system_and_tools_changed`, which can hide the true cause.

Comparing the two requests gives no useful pair diff, since they are simply different conversations. The fix is to correct the session keying, so the developer should inspect session keys and any multiplexed store that serves several conversations.